The `model` parameter on Claude Platform on AWS takes the bare first-party ID, such as `claude-opus-5-6` or `claude-sonnet-5-6`. An `anthropic.` prefix must not be added; prefixed IDs belong to Amazon Bedrock, a different, partner-operated service.

```python
from anthropic import AnthropicAWS

client = AnthropicAWS()  # Python; region and workspace ID from the environment
client.messages.create(
    model="claude-sonnet-5-6",
    max_tokens=1024,
    messages=[{"role": "user", "content": "Hello"}],
)
```

The string is identical to the one used with the first-party `Anthropic()` client.